The Gem MCP is Gem's connection for working with recruiting data in Claude, offered as a plugin in the Claude marketplace. Among its 24 listed tools, four have "project" in their names:

```
get_project
save_project
archive_project
edit_project_enrollment
```

Three of them are named for getting, saving and archiving a project, and the fourth is named for editing a project's enrollment.